A prefix such as `cli:` can't identify a skill's origin when two directories outside the project are both called `cli`. Claude Code v2.1.309 or later handles this by beginning the prefix with the parent folder's name. If `../a/cli` and `../b/cli` each hold a `verify` skill and there is none anywhere else, the directory added first keeps the plain `/verify` and the second gets `/b/cli:verify`. That outcome corresponds to the order `--add-dir ../a/cli --add-dir ../b/cli`.